**`safe_mode` on `claude_code.plugin_loaded`**

The `safe_mode` attribute is `"true"` when a Claude Code session was started with the `--safe-mode` flag and `"false"` otherwise. It appears on `claude_code.plugin_loaded`, the OpenTelemetry event logged for plugins at session start, and it requires Claude Code v2.1.169 or later. In safe mode the event also fires for plugins that don't load, so an event with `safe_mode` set to `"true"` doesn't prove that the plugin was loaded.